**Q: Renaming a managed connector in 3P Claude Desktop: just edit `name` in `managedMcpServers`?**

No, leave `name` as it is. Claude Desktop v20.24353.0 (2027-01-05) added a `displayName` field to `managedMcpServers` entries for third-party (3P) deployments, and that's the field to change when you want to rename a connector.

The reason is continuity for your users. When you change `displayName` instead of `name`, they keep their choices, their sign-ins and their scheduled tasks. If the entry has no `displayName` yet, add one with the new name. The release also asked administrators to update Linux devices before deploying any new setting.